**Questions and Answers: Athena Intelligence, Ambiguity and Messy Data**

*What did Athena Intelligence want from a model?*
Athena is a startup that automates enterprise knowledge work with an autonomous agent. In Anthropic's case study, founder and CEO Brendon Geils listed four needs: reasoning through ambiguity, following complex instructions, maintaining quality across long workflows, and explaining reasoning within strict compliance frameworks. He said, "Claude was the best fit."

*Could the platform always run long workflows?*
It could not. During the Claude 3 era Athena was primarily a copilot that helped with single tasks like drafting summaries and querying data, and multi-step workflows broke down. Claude Sonnet 3.5 improved instruction-following enough for Athena to execute multi-step workflows described in plain English reliably, which removed the need for custom model training. End-to-end professional workflows, which the platform plans, executes, adapts and delivers, began with Claude Sonnet 4.5 and Claude Opus 4.5.

*Is there an example of a customer with disordered data?*
A global food and beverage company approached Athena while its business units were being renamed and its databases were being merged. Its legacy systems were full of conflicting records. An earlier AI platform had failed in that environment because it could function only with clean, consistent data.

*Does Athena ask customers to clean their data before starting?*
Geils said that this was the message a year before he spoke: the company would tell customers, "you need to clean your data first." His view at the time of the case study was different. "Now, the agents are better than humans at handling messy data," he said.